**"Browser extension is not connected": three causes**

"Browser extension is not connected" is an error that Claude Code's Chrome integration returns for one of three reasons:

- The Claude in Chrome extension isn't installed and running in Chrome.
- The extension is signed in to a different claude.ai account or organization than Claude Code.
- The organization's IP allowlist rejects the connection to `bridge.claudeusercontent.com`.

The second cause applies even with a matching account if the organizations differ.